An MCP server that an organization provides through Claude Code's managed settings is described the way `.mcp.json` describes an `http` or `sse` server. It must have an `https://` `url`, and it may add `headers`, `oauth` or other HTTP and SSE options. An entry that doesn't pass validation is dropped. These entries sit under their server names in the `managedMcpServers` object (Claude Code v2.1.259 or later), and until that key is set, managed settings supply no servers.

```json
{"managedMcpServers": {"search": {"type": "http", "url": "https://search.example.com/mcp"}}}
```